The `id_token` is one of two things to look for when testing a Sign in with Claude app, a beta feature set up as an OAuth app in the Claude Console. Run the sign-in flow as one of the app's test users, the people allowed in while the app is in testing. On the way through, Claude's approval page should show the name of your app. At the end, the token response that your app receives should contain an `id_token`.